User profiles, which identify a platform's end customers to Anthropic, need different handling for some customers of Enterprise Frontier Safeguards (EFS) on Amazon Bedrock. An end customer who already has a profile and keeps it gets that profile marked as eligible, with no new one created. For one who buys API access from the platform, the profile's access type is set to `passthrough`. One who serves Claude to their own customers needs two profiles, because only their internal use gets EFS.